**What admin tooling ships with self-hosted Claude Managed Agents, and will it run on my Intel Mac?**

You get a console and an admin CLI, and they do different jobs.

The console is a webpage at your server's address. People sign in through your identity provider, then create agents and run sessions there.

The admin CLI is `cma-server-admin`. It creates environments and their environment keys, which are the credentials held by workers that poll the server. Its platforms are Linux (x86-64 and Arm) and macOS on Apple silicon. An Intel Mac isn't on that list, so run `cma-server-admin` from a Linux machine or a Mac with Apple silicon.